**Keeping API keys out of shared environment variables**

Members' sessions read the environment variables of an organization-shared Claude Code cloud environment, so an API key doesn't belong among them. When those sessions need to call an API, an Owner on a Team or Enterprise plan should open the **Cloud environments** page in admin settings, edit the Anthropic-hosted environment, and store a narrowly scoped key there as a network secret, which Anthropic's agent proxy adds to requests for the listed hosts.